Access Transparency gets switched on for a workspace on Claude Platform on AWS when you attach a customer-managed encryption keys (CMEK) key to it, unless the workspace already has it on. You can't turn Access Transparency off. Anthropic's approval of your organization for Access Transparency is also among the prerequisites, and without it Anthropic can refuse to attach the key.